Yusuf is designing a warehouse table to hold a daily snapshot of which team groups have their own Claude Code configuration. Before creating columns, he needs the exact shape of the data.

His feed is `GET /v1/organizations/claude_code/managed_settings/rbac_groups` in the Claude Code Managed Settings API (beta, Claude Enterprise organizations only). The response has two top-level fields: `data`, an array of `BetaClaudeCodeRBACGroupManagedSettingsSummary` objects, and `next_page`, a token for fetching the following page. Each object describes one RBAC (role-based access control) Group through five fields:

- `type`, always `claude_code_rbac_group_managed_settings_summary`
- `rbac_group_id`, the group's ID, prefixed `rbac_group_`
- `rbac_group_status`, an object with a `type` of `active`, `deleted` or `unknown`
- `created_at`, an RFC 3339 timestamp
- `updated_at`, an RFC 3339 timestamp

None of these fields holds a rank. Precedence is conveyed by order, highest first, so Yusuf should record each entry's position himself.